**A wedding planner app nearly builds its own notes database**

The developer of a wedding-planning assistant learns that memory writes are refused from `limited` cloud sandboxes on Claude Managed Agents (beta, header `managed-agents-2026-04-01`). She starts sketching a separate database so that the agent can keep recording guest counts and venue choices.

That database isn't needed. The memory store restrictions apply only to Claude API calls made from the sandbox. Calls that create, update or delete memory stores or memories, archive a store, or redact a memory version already return 403 with any organization's key. File access is a different path: memory stores are mounted under `/mnt/memory/`, and the agent can still read and write files there, as each store's access mode allows.

Her agent saves its notes as files in the mounted store, so it keeps working. Only sandbox code that manages memory through the API has to move out.